Lucas wrote a custom command for his support team that builds a ticket label from two capital letters and a value that the user supplies. After an update, the label comes out as the literal text `ID$1`, with nothing filled in.

Claude Code 2.1.347 changed how skills and commands treat this pattern. A `$N`, meaning a dollar sign followed by a number, stays as written when it comes after one or two capitals, as it does in `ID$1`.

The form to use instead is:

```
$ARGUMENTS[1]
```

Lucas replaces the `$1` in his label with `$ARGUMENTS[1]`. Since the change covers skills as well as commands, he also searches his team's skill files for a `$N` that follows one or two capital letters.